People are used to addressing automated systems in certain ways and expect rigid menus, ASAPP's Nirmal Mukhi observed in an Anthropic case study. That study reports a different pattern at ASAPP: short commands give way to natural conversation after only a few exchanges, and context carries through the whole conversation, sparing customers from repeating themselves. The system it describes is GenerativeAgent, ASAPP's automated customer service product, which runs on Claude.